Someone reviewing Claude API cost changes has to tell tested results from estimates. A tested change shows the cost per task that was expected next to the cost per task actually measured, and states whether the pass rate held; the `/claude-api cost-optimize` report marks it "applied and measured". Changes without such results receive one of two other tags, "proposed" or "needs an eval", so each diff in the report shows its status.